Four causes can keep a reply from appearing after the Slack bridge for Claude Managed Agents (anthropics/claude-quickstarts) has started a session. The Anthropic endpoint may be unsaved or in the wrong workspace, shown by zero POSTs to `/managed-agents/webhook`. The `ANTHROPIC_WEBHOOK_SIGNING_KEY` may mismatch, shown by a 401. The `SLACK_BOT_TOKEN` may be wrong, possibly an `xapp-` token, shown by `chat.postMessage failed` with `invalid_auth`. Or `chat:write` may be absent, shown by `missing_scope`. This checklist applies when the bridge has logged `[agent] kickoff`.